**Confirming that a Write redirect works**

Proof that a path-rewriting `PreToolUse` hook works shows up in the Claude Agent SDK message stream, where the Write tool's result gives the prefixed path. To get there, request a file from the agent after pointing the hook's `updatedInput` at a location you can write to. That means swapping the `/sandbox` prefix for one such as `/tmp/sandbox`, shown here in TypeScript, where `toolInput` is the Write call's input and `originalPath` its `file_path`.

```typescript
updatedInput: {
  ...toolInput,
  file_path: `/tmp/sandbox${originalPath}`
}
```